The Windows architecture in the Zoom plugin's guide "SDK Wrappers and GUI Integration" (Anthropic's knowledge-work-plugins repository) stacks three layers for using the Zoom SDK from C#/.NET. At the top is a C# application in WPF, WinForms or .NET. Below it sits a C++/CLI wrapper, `zoom_sdk_dotnet_wrap.dll`, and at the bottom is the native Zoom SDK, `videosdk.dll` or `sdk.dll`. The C# layer and the wrapper meet at a managed/unmanaged boundary, and the wrapper meets the SDK at a native C++ interface.